**Can a Managed Agents web tool list a local name, an IP or a whole suffix?**

None of these is accepted by Claude Managed Agents (beta header `managed-agents-2026-04-01`). Names ending in `.internal`, `.local`, `.localhost`, `.localdomain` or `.invalid` are refused, along with `localhost` and one-label names like `intranet`. An address, whether IPv4, IPv6, bracketed or shorthand such as `127.1`, must be replaced by the site's domain name. Suffixes such as `com`, `co.uk` and `gov.uk` need a full domain like `example.co.uk`. Whitespace, credentials, or a hyphen at either end of a label also cause rejection. The rules cover `allowed_domains` and `blocked_domains` on `web_search` and `web_fetch`.